A commercial cleaning company's owner loses evening callers to voicemail and has no sales staff to find new accounts. Partner statements on Claude for Small Business, Anthropic's set of connectors and workflows, describe an integration for each gap. RingCentral says that an after-hours voicemail or chat message becomes a qualified lead with a reply drafted by morning, and that every RingCentral customer gets this. For new business, the statement on Apollo says that owners describe once who they sell to. Apollo's GTM (go-to-market) engine then builds a ranked prospect list, drafts outreach for the owner's approval, and keeps the pipeline full, all in one conversation. The cleaning company's owner would describe her ideal client a single time and approve the outreach drafts. Both descriptions are the partners' own claims.